**What is this `thinking_mismatch_allowed` thing in my Claude API response?**

It reports a thinking block that failed the prefix check but still reached Claude. The check fails when `system`, `tools`, or an earlier message changed after the block was produced, or when a thinking block between others was left out or moved. With `prefix_mismatch_behavior` unset, Claude Fable 5.1, Claude Opus 5.5, Claude Sonnet 5.5, and Claude Haiku 5.5 might return no error for that. If you send the beta header `thinking-binding-controls-2026-08-01`, each such block gets its own entry in `input_transformations`:

```json
{
  "input_transformations": [
    {
      "type": "thinking_mismatch_allowed",
      "path": "messages.1.content.0",
      "reason": "prefix_binding_mismatch"
    }
  ]
}
```

Three failing blocks that reached the model would show up as three entries.